Claude Code's OS-level sandbox wraps every shell command in a `claude plugin eval` run as soon as `Bash` is granted in any form. It confines writes to the run's workspace, makes your home directory and Claude Code configuration unreadable, and limits network access to domains granted through a `WebFetch` rule.

```bash
claude plugin eval . --allow-tools "Bash(npm test *)" "WebFetch(domain:example.com)"
```

The machine needs a sandbox backend for this, and plugin evals need Claude Code v2.1.269 or later.